A vulnerability scan in Claude Code can be slow, can consume a significant number of tokens, and needs Claude Code kept open throughout, and the Claude Security plugin waits for your confirmation before running it. Ahead of that confirmation you settle the scope. Having read the repository, the plugin proposes all of it or one focused area, and replying "I don't know" lets it select a default suited to the repository's size. This sequence follows from choosing **Scan codebase** in the `/claude-security` menu.